Claude drafting a requirements and design spec does not, by itself, send the work to engineering. A person must accept it, and that person is the product owner, who brings in a technical lead when the organization rates the change as higher risk. This call on spec.md and its intent.md is never left to anyone other than a human teammate. In Claude Academy's AI-native SDLC playbook, that acceptance opens Stage 3: Build with its plan mode play.